`autoMode.environment` is a settings field for auto mode in Claude Code, the mode that runs without routine permission prompts by passing tool calls through a classifier. The field tells that classifier which repositories, buckets, and domains are trusted. From this list the classifier works out what "external" means, and any destination that isn't listed is a potential exfiltration target. For most organizations it is the only `autoMode` field that needs to be set.